Start and stop notifications for Zoom Realtime Media Streams (RTMS) reach a General App through event subscriptions, and the number needed depends on whether webinars are in use. A meetings-only app selects two events: `meeting.rtms_started` and `meeting.rtms_stopped`. An app that also handles webinars selects four, because it adds `webinar.rtms_started` and `webinar.rtms_stopped`. The Zoom plugin's `zoom-rtms` skill, kept in anthropics/knowledge-work-plugins, marks the webinar pair "if using webinars".